**Q: Highest effort gives the best answers, so I'll just set `max` on Claude Sonnet 5.6 and be done. Any downside?**

There are two. Claude Sonnet 5.6 offers five effort levels through `output_config.effort`, and at `max` it can spend many more tokens with no improvement in the result. It can also hit your `max_tokens` limit and return no text at all. That limit is `maxTokens` in the Java and PHP SDKs and `MaxTokens` in C# and Go.

Make `max` the last level you try. Start at `medium`, the default, or at `low` if your code previously ran without thinking, then compare quality and cost across levels on your own tasks.